**Obtaining a SIP URI and listing PAC accounts in Zoom**

An app that needs a meeting's SIP URI with passcode sends a POST request to the Zoom Meetings API: `POST /meetings/{meetingId}/sip_dialing`. To list a user's PAC accounts, it sends `GET /users/{userId}/pac`, the single operation that the PAC tag contains. In the REST API reference of the Zoom plugin for Claude, kept in anthropics/knowledge-work-plugins, the SIP call has the operation ID `getSipDialingWithPasscode` and the PAC call has the operation ID `userPACs`.